**Notes that last one session versus notes that persist**

The research agent in the Claude Cookbook context engineering example (March 20, 2026) can take notes that are not carried into later sessions. Such notes go into an in-session Python list through `notes.append(finding)`, and the confirmation returned to the model labels them "session-local". The custom tool responsible is `record_finding`, whose description tells the model that findings are not persisted across sessions. For a result that a later session should build on, the right mechanism is the Claude API memory tool (`memory_20250818`), which writes to external storage that the developer implements.